**Q: Can the parallel workers just reuse the coordinator's system prompt? I'm adapting the Claude API orchestration-mode example and would rather keep one prompt.**

The example gives them a separate one. Its main loop uses a general-purpose agent prompt, while each subagent in the Python `run_subagent` function gets this:

```python
subagent_system = (
    "You are one agent in a larger parallel fan-out, assigned a single subtask. "
    "Investigate it directly, using bash to check facts rather than guessing, and finish "
    "by calling report_findings exactly once. Return findings, not narration."
)
```

That text tells the model its place: one agent among many running in parallel, responsible for a single subtask. It then sets three expectations. Facts should be checked with the bash tool rather than guessed, the work ends with exactly one call to `report_findings` (the tool that submits results), and the output should be findings rather than a narrative.